A Gradle dependency and options mapping on Android, and the Podfile with optional ReplayKit/app group fields on iOS: these are the platform setup items for a React Native app that embeds Zoom meetings. They matter because the native iOS/Android Zoom Meeting SDK dependencies must be configured even when the app uses the JavaScript wrapper `@zoom/meetingsdk-react-native`. The point appears among the critical notes of the Zoom plugin's `zoom-meeting-sdk-react-native` skill in Anthropic's anthropics/knowledge-work-plugins repository.